**What adding `owner/*` removes from a Claude Tag Bundle**

When Claude's GitHub App no longer reaches a repository in a GitHub organization, a Claude Tag Bundle's access to that repository is dropped if an update adds `owner/*` for the organization. This is the only case in which a repository update touches access that reading the Bundle's repositories would not return, and all other such access is left as it is. The behavior belongs to Update Bundle Repositories in the beta API:

```
POST /v1/organizations/claude_tag/bundles/{bundle_id}/repositories
```